Marta maintains a small Python service and spends most of her day in a terminal. Whenever she wants help from Claude, she switches to a browser window, pastes in a chunk of code, copies the answer back and loses her place in the shell. She would rather stay where she already works.

Claude Code is the Anthropic product that fits her habit. It is an agentic coding assistant that runs in the terminal, so Claude is available directly in the command line for programming tasks. Anthropic treats it as an example of an AI agent in action, which is what the word "agentic" points to. After completing the Claude Code setup, Marta can bring her programming tasks to Claude from the same command line she uses for the rest of her project.